**The validate call for my encryption key returned a response object. That means Claude Platform accepted the key, doesn't it?**

A response alone doesn't tell you that. Validating a customer-managed encryption key (CMEK) through the Admin API reports its outcome in two fields, which the Python SDK exposes as `validation.status` and `validation.error`:

```python
import anthropic

client = anthropic.Anthropic()

validation = client.organization.external_keys.validate("ekey_<id>")

print(f"status: {validation.status}")
print(f"error: {validation.error}")
```

Replace `ekey_<id>` with your external key ID. A key that passed produces `success` and a null `error`:

```json
{ "type": "external_key_validation", "status": "success", "error": null }
```

When `status` is `failure`, read `error`, which explains why the key didn't pass.